**Cluster is prepped and my values file is written. What's the actual command to install the Claude Managed Agents Kubernetes chart, and am I done afterward?**

The `cma-sandboxes` chart for Claude Managed Agents (beta) installs from Anthropic's public registry. With your settings saved as `cma-values.yaml`, run:

```bash
helm install cma \
  oci://us-docker.pkg.dev/anthropic-public-registry/sandboxes/charts/cma-sandboxes \
  --version 0.1.2 \
  --namespace cma \
  -f cma-values.yaml \
  --wait
```

This installs chart version 0.1.2 as a release named `cma` in the `cma` namespace.

One step remains once Helm finishes: run the preflight check that the install guide describes. The guide is `sandboxes/kubernetes/README.md` in the `anthropics/anthropic-cli` GitHub repository, and it also covers upgrades and key rotation.